**Q: I left the date off and typed `claude-haiku-4-5` in my Claude API request. Did I get the name wrong, and which model answers?**

The name is valid. On the Claude API, `claude-haiku-4-5` is a convenience alias for Claude Haiku 4.5, and a request that uses it resolves to the model's pinned snapshot, the ID with the date on the end:

```
claude-haiku-4-5  ->  claude-haiku-4-5-20251001
```

Either string therefore gets you Claude Haiku 4.5. The alias does not point to Claude Haiku 5.5, the current Haiku model. Other platforms list their own IDs; Amazon Bedrock's `bedrock-runtime` endpoint, for instance, uses `global.anthropic.claude-haiku-4-5-20251001-v1:0`. Aliases and snapshots in general are explained at https://platform.claude.com/docs/en/about-claude/models/model-ids-and-versions.